Stored analytics exports from the second half of November 2026 may disagree with a fresh pull, and the first affected day depends on the metric. For project activity it is November 20, 2026 (UTC), under a fix scheduled for November 24, 2026. For connector users it is November 19, and for web searches November 17. Days before each cutoff were left as they were. These three undercount corrections, described on November 23, 2026, were made to the Claude Enterprise Analytics API.